**Why resending to Fable 5 keeps failing**

Sending a blocked conversation to Claude Fable 5 a second time produces a second refusal. The content that tripped the safety classifier remains in the history, so the same model blocks it again. A working router does two things: it sends the retry to Opus 4.8, and it stores its own indicator that keeps all remaining turns of that conversation on Opus 4.8. The condition that should trigger both steps is a response with `stop_reason: "refusal"`.